`PermissionRequest` hooks behave differently in Cowork cloud sessions as of Claude Code 2.1.300. When a hook's allow contains a `setMode` update, that update is now ignored. Only the `setMode` part is skipped, and the rest of the approval still applies. The changelog describes this change specifically for Cowork cloud sessions.